**Q: I've lost track of which third-party tools are running on my website. How would iubenda's plugin for Claude know what belongs in my privacy policy?**

According to the iubenda plugin's listing in the Claude marketplace, iubenda's privacy policy generator builds the policy from the services your site actually uses. There are two ways to get those services in.

One is to add them from iubenda's catalog, which holds thousands of services. The other suits your situation: run the cookie scanner, which finds the trackers and third-party services on your live site. Scanning and adding are described as two steps, so once the scanner has reported, you then add what it found to your policy.